**Q: How many times does the Anthropic PHP client retry if I configure nothing, and can I change that for one specific request?**

The default in the Claude API PHP SDK is 2 retries. The number lives under the `'maxRetries'` key of `requestOptions:`, which you can pass to the client or to a single call, on `create()` and the other methods:

```php
// every call from this client
$client = new Client(requestOptions: ['maxRetries' => 4]);

// this call only
$message = $client->messages->create(
    model: 'claude-opus-5-6',
    maxTokens: 1024,
    messages: [['role' => 'user', 'content' => 'Hello']],
    requestOptions: ['maxRetries' => 1],
);
```

`new Client()` accepts neither `maxRetries:` nor `timeout:` as a named argument. Both are options inside `requestOptions:`, although the SDK doesn't enforce `'timeout'`; a working timeout goes on the HTTP client.